To confirm that a finished Excel financial model holds together, Claude is told to begin with five tests. It spot-checks the formulas, alters an assumption to see that the change flows through correctly, switches between scenarios, confirms the blue/black/green text color coding, and makes sure every year of the balance sheet balances. These make up the first half of a ten-item model-integrity checklist, Step 9 (Quality Check), in Task 2 (Financial Modeling) of the equity-research initiating-coverage skill in anthropics/financial-services, Anthropic's GitHub repository.